Where does spend on Claude Code and Cowork actually go? One way to answer is to break a user's Claude history down by per-project health, cache rebuilds, model mix, sub-agent fan-out, marathon share and length distribution. Those six measures are what the token-doctor skill examines. The skill belongs to the AI Adoption plugin, which is listed in the Claude marketplace.